With the Compliance API switched off, an Activity Feed request on Claude Platform on AWS fails instead of returning a list. The remedy has three steps: enable the **Compliance API** toggle at platform.claude.com/data-controls/compliance, which is the Compliance page of the Claude Console, allow roughly 1 minute, and resend. You can recognize this case by a 400 error that reads `Compliance API is not enabled for this organization`.